Stopping a rubric-graded task early, for instance because its description turned out to be wrong, does not cost the client its Claude Managed Agents (beta) session. The task, called an outcome, is paused and recorded as `result: "interrupted"`, and the session settles at `idle`, where a corrected outcome or a plain message can follow. This does not work while the session sits paused at its budget, where the request is accepted but ignored and the outcome stays active. The event to send is `user.interrupt`.